Getting from a table of data to a finished chart takes four steps in a workflow Anthropic wrote for Claude. It begins with examining the data to choose a chart, moves on to working out colors from context, and ends with rendering and inspecting the output. Between those comes a short scratchpad script: it imports the chartkit helper module, draws with plain matplotlib (a Recharts component when the output is interactive), applies the typographic frame through `finish`, and saves. The workflow is defined in the graphing skill of the claude-tag-data-viz plugin.